# Troubleshooting: rate limit figures are missing from the Claude Code status line

**Symptom.** Your status line script, which reads Claude Code's JSON session data from stdin, is meant to show usage such as `5h:` and `7d:` percentages. It shows only the model name, prints `null`, or fails with an error.

**Check whether the data should exist.** Claude Code includes the `rate_limits` object only for subscribers to claude.ai Pro, Max, or Ultra, or behind a Claude apps gateway that has spend limits. Even then it arrives only after the first API response. A line containing just `[model]` is the intended output when there is no rate limit data. Once data is present, the output takes the shape `[model] | segments`, using whichever of the `5h:`, `7d:` and `spend:` segments are available.

**Fix a script that assumes the fields exist.**

In Bash, the `// empty` fallback makes `jq` emit nothing when `rate_limits` is absent, and a `-n` test then skips the segment:

```bash
FIVE_H=$(echo "$input" | jq -r '.rate_limits.five_hour.used_percentage // empty')
LIMITS=""
[ -n "$FIVE_H" ] && LIMITS="5h: $(printf '%.0f' "$FIVE_H")%"
[ -n "$LIMITS" ] && echo "[$MODEL] | $LIMITS" || echo "[$MODEL]"
```

Python scripts chain `.get()` calls with empty dictionaries as defaults and compare the result with `None`:

```python
parts = []
rate = data.get('rate_limits', {})
five_h = rate.get('five_hour', {}).get('used_percentage')
if five_h is not None:
    parts.append(f"5h: {five_h:.0f}%")
```

For Node.js, optional chaining plays the same role, paired with a `!= null` test:

```javascript
const parts = [];
const fiveH = data.rate_limits?.five_hour?.used_percentage;
if (fiveH != null) parts.push(`5h: ${Math.round(fiveH)}%`);
```